**One Java method call, up to three requests**

A developer who calls `client.messages().create(params)` once in Java may find that the request went to the Claude API three times. The first send failed with a retryable error, such as a dropped connection or a 429 response, the second failed as well, and a third followed. This is the default retry behavior of the Anthropic Java SDK, which allows as many as two retries for certain errors when no custom count has been set.